`openai-processing-ms` and `openai-version` are OpenAI headers with the status "not returned" in the Claude API's OpenAI SDK compatibility layer. The layer lets an official OpenAI SDK call Claude models, and it supports several other OpenAI headers, such as `retry-after` and `x-request-id`, but never these two. Code that reads headers directly must not assume that either one is present in a response from Claude, and any logic built on them needs to be removed or made optional.